Late on a Thursday, Henrik is debugging a video page for a real estate agency's virtual viewings. His camera button does nothing, and logging shows that the variable holding his media object is undefined. He had set it up at the top of the file, before connecting to the session.

The order is the bug. In the Zoom Video SDK for Web, the stream is only available after joining, a point the Zoom plugin's singleton hierarchy guide in Anthropic's knowledge-work-plugins repository lists among its critical timing rules. Calling `client.getMediaStream()` before `await client.join(...)` returns undefined.

```javascript
// WRONG - stream is undefined
const stream = client.getMediaStream();
await client.join(...);

// CORRECT - get stream after join
await client.join(...);
const stream = client.getMediaStream();
```

Henrik moves the `getMediaStream()` line below the awaited join.